On the web version of a strength-training coach, workout plans type out gradually. The new tablet version, attached to the same Claude Managed Agents session, gets each plan as one finished block, with no `event_start` or `event_delta` events.

Two causes produce this symptom. The first is that the connection never opted in to live previews, the feature that streams partial text. `event_deltas[]` applies per connection, not per session, so the web client's setting does nothing for the tablet. Each stream asks for itself, as in Python:

```python
stream = client.beta.sessions.events.stream(
    session_id=session.id,
    event_deltas=["agent.message"],
)
```

The second is that the turn ran on a different thread from the one being read. Listing `GET /v1/sessions/{sid}/threads` shows which thread ran, and that thread's own stream, opened with the same opt-in, carries its previews.